**I've already set up another claude-for-legal plugin. Will `regulatory-legal` make me describe my company all over again?**

It shouldn't, if a shared company profile was saved. The `regulatory-legal` plugin's `cold-start-interview` skill looks for `~/.claude/plugins/config/claude-for-legal/company-profile.md`. When that file exists, Claude is told to show a one-line confirmation of who you are and where you work; you can say "update" to change it, and once you confirm, the company questions are skipped.

When the file is missing, Claude asks those questions and writes the profile using the template `references/company-profile-template.md` in the plugin root. The other legal plugins in anthropics/claude-for-legal can then read it and skip the same questions.